Five skills divide up the lifecycle of a Falcon Fusion workflow when Claude builds one: one skill handles orchestration, one authoring, one deployment, one execution, and one the management of lookup files. Each is specialized for its part of the work. This set of five belongs to the CrowdStrike Falcon Fusion plugin, which is listed in the Claude marketplace.